**Q: I'm writing a switch over cloud recording states for a Zoom Video SDK Windows client. Which values should I cover?**

The Windows Video SDK cloud recording guide in the partner-built Zoom plugin (anthropics/knowledge-work-plugins) lists five `RecordingStatus` values, which reach your delegate through the `onCloudRecordingStatus` callback:

- `RecordingStatus_Start` means recording has started.
- `RecordingStatus_Stop` means recording has stopped.
- `RecordingStatus_Pause` means recording is paused.
- `RecordingStatus_Connecting` means it is connecting to the recording service.
- `RecordingStatus_DiskFull` means recording stopped because storage is full.

Two of them describe a stopped recording, so the guide's `RecordingManager` wrapper sets its `m_isRecording` flag to `false` for both `RecordingStatus_Stop` and `RecordingStatus_DiskFull`. Its switch also includes a `default` branch that prints any other status.